Can a tool be discovered when its name lacks the word being searched for? On Claude Platform it can, because the text that gets searched extends to the tool's description, the names of its arguments and the descriptions of those arguments. A tool called `search_files` described as "Search through files in the workspace" exposes "workspace", and its `file_types` argument name is searchable too. This coverage belongs to the tool search tool, which Claude 4.5 and later models use to load definitions on demand.